Whether an artifact went into the Claude app or came out of it determines where the claude-api skill's eval report expects the link. An image supplied as input is referenced from the `results.jsonl` row for that case. A file that the app generated is referenced from the trace turn. Either way the artifact is saved separately as a sidecar file, and the link that enables inline display goes in the structured slot named `attachments`.